The IT generalist at a small physician group is asked to "hook Claude up to the Medicare coverage rules." His first idea is to download policy documents, keep them in a shared folder and have staff paste them into chats.

The CMS Coverage integration replaces that plan. It relies on Claude's ability to use remote connectors, and through its connector Claude searches the CMS Medicare Coverage Database for Medicare Part B policies; Part A inpatient coverage and Part D formularies are not included. Setup consists of adding the connector. An individual user opens Settings > Connectors, finds "CMS Coverage" and clicks "Connect". On Team and Enterprise plans, an organization Owner adds it under Admin settings > Connectors. Connecting means agreeing to abide by any applicable third-party license agreements that govern the returned data.